**SDK helpers for the memory tool**

The Python, TypeScript, Java and C# SDKs for the Claude API provide helper classes or functions for implementing the memory backend. The backend is the developer-controlled code that stores the files used by the memory tool, a client-side tool that lets Claude save and retrieve information across conversations in a `/memories` directory. The reference implementations carry no built-in access control, so a multi-user system still adds authentication and per-user directories in its handlers.